# Repository conventions: where our Claude Code Skills live

This project uses custom Agent Skills with Claude Code. A custom Skill is a directory we write ourselves, containing a `SKILL.md` file with a name, a description and instructions.

## Two locations

```text
.claude/skills/              # project Skills
  release-notes/
    SKILL.md

~/.claude/skills/            # personal Skills
  my-commit-style/
    SKILL.md
```

Put a Skill under `.claude/skills/` when it describes how this project works. Use `~/.claude/skills/` for a Skill that reflects your own habits. In both places the unit is the same, a directory with `SKILL.md` inside.

## No upload step

Contributors who have used Skills on the Claude API will remember uploading them through the `/v1/skills` endpoints. Claude Code has no such requirement. Its custom Skills are filesystem-based, and Claude discovers and uses them automatically.

## What ships with Claude Code

The open-source Claude API skill is bundled, as one of the built-in commands and Skills that come with Claude Code. You do not need to copy it into either directory.

Anthropic's pre-built document Skills for PowerPoint, Excel, Word and PDF are not available in Claude Code. Do not write project instructions that assume they are present.

## If a task needs the pre-built document Skills

Support varies by product. The Claude API and claude.ai each handle both pre-built and custom Skills, whereas Claude Code handles custom Skills without the four document Skills. Move such work to claude.ai or the Claude API. Claude Managed Agents can use Skills as well, attached in the agent's `skills` array or loaded from a GitHub repository mounted on the session.